If a line near the top of a Claude prompt carries the current time or a one-off identifier, each request is unique and Claude API prompt caching has nothing to reuse. The failure is silent, so it has to be found by reading the code that builds the prompt prefix. The calls to search for are `datetime.now()`, `Date.now()` and `time.time()` in the system prompt, along with `uuid4()`, `crypto.randomUUID()` and request IDs early in the content.

```javascript
// JavaScript: a new timestamp in the system prompt on each call
const system = `Generated at ${Date.now()}\n` + instructions;
```